**Worked example: a stock-level tool answered by hand in Go**

A warehouse app lets Claude ask how many units of a product are on the shelf. The app uses the Anthropic Go SDK and writes its own loop on the Messages API.

First the tool is described as a `ToolParam`. `Tools` accepts only `ToolUnionParam` values, so a pointer to it goes into `OfTool`:

```go
t := anthropic.ToolParam{
    Name:        "stock_level",
    Description: anthropic.String("Units in stock for a SKU"),
    InputSchema: anthropic.ToolInputSchemaParam{
        Properties: map[string]any{"sku": map[string]any{"type": "string"}},
    },
}
tools := []anthropic.ToolUnionParam{{OfTool: &t}}
```

Inside the loop, after `client.Messages.New` returns `resp`:

```go
messages = append(messages, resp.ToParam())
if resp.StopReason != anthropic.StopReasonToolUse {
    break
}
results := []anthropic.ContentBlockParamUnion{}
for _, block := range resp.Content {
    switch variant := block.AsAny().(type) {
    case anthropic.ToolUseBlock:
        var in struct {
            SKU string `json:"sku"`
        }
        if err := json.Unmarshal([]byte(variant.JSON.Input.Raw()), &in); err != nil {
            log.Fatal(err)
        }
        results = append(results,
            anthropic.NewToolResultBlock(block.ID, countUnits(in.SKU), false))
    }
}
if len(results) == 0 {
    break
}
messages = append(messages, anthropic.NewUserMessage(results...))
```

Reading from the top, `resp.ToParam()` turns the `Message` that came back into the `MessageParam` that history stores. The comparison with `anthropic.StopReasonToolUse` ends the loop when Claude is not asking for a tool. Each item in `resp.Content` is a `ContentBlockUnion`, and the type switch on `block.AsAny()` picks out the tool calls. `variant.JSON.Input.Raw()` supplies the arguments as a raw JSON string, which `json.Unmarshal` decodes. `countUnits` is the app's own function and returns a string. `NewToolResultBlock` takes the tool call's id, the content and an `isError` flag, and `NewUserMessage` packages all results into a single user turn.